**If Anthropic won't accept the region or name I chose for our EFS bucket, what will the activate request send back? I'm writing the error handling in advance.**

Expect a 400 error that has no `error.details.error_code`. That is the response when Anthropic refuses the bucket's AWS account ID, bucket name, or region during activation. The instructions are in the error's `message`, which says what to do, so log it or show it to whoever runs the script.

This applies to the Admin API's activate request for an External Storage, Anthropic's record of the Amazon S3 bucket you use for customer-owned storage in Enterprise Frontier Safeguards (EFS, beta). In the Python SDK, the call is `client.beta.organization.external_storage.activate("estrg_01SDCCSbTxrXDpWc1phhtcfK")`. Write the handler so that a missing error code doesn't break it.